**`status` on List API Keys**

`status` is an optional query parameter of List API Keys, the Claude API's beta endpoint `GET /v1/organizations/api_keys`. It filters the results by API key status and takes a single value from a set of four: `"active"`, `"archived"`, `"expired"` or `"inactive"`. The request below lists only the keys whose status is `active`:

```bash
curl "https://api.anthropic.com/v1/organizations/api_keys?status=active" \
    -H 'anthropic-version: 2026-10-21' \
    -H "Authorization: Bearer $ANTHROPIC_API_KEY"
```